Pressed for time before a call, Yvonne, an in-house counsel, wonders whether the precautions on her exported spreadsheet are really needed. The file holds only counterparty names and clause quotes, and she will be the first to open it.

The integration-management skill in Anthropic's corporate-legal plugin leaves no room for skipping them. Of its formula injection defense, which stops outside text in a cell from running as a formula, it says: "This is not optional." Its reason is that a spreadsheet the user opens in Excel that triggers a macro or exfiltrates data via DDE is a supply-chain attack on that user. Yvonne is the person at risk, and party names and contract quotes are text that the skill treats as attacker-controlled.

Claude is accordingly told to prefix such cells with a single quote and, in CSV, to apply RFC 4180 quoting.